**Questions and answers: keeping eval numbers comparable in the single-agent-loop-kit**

These answers describe Step 1 (Baseline) of the skill in Anthropic's single-agent-loop-kit, which scores a multi-agent system before it moves toward a single loop.

*What is a comparison supposed to tell us?*
Two things: whether the change improved the system, and whether it broke something. Score, latency and token counts cover improvement. Breakage is visible only where the eval contains a task positioned to notice it.

*Can one variant use a different model?*
No. The skill has Claude write the exact model id in `PLAN.md`, the plan file, and use it for every variant. In the skill's words, "A comparison across two models measures the models, not the change."

*Why not run each task once?*
A single rep cannot show how much the score moves by chance. The unchanged system therefore runs as variant `baseline` with two or three reps per task.

*Why record how the run was made?*
Results folders outlive the session that produced them. The model, commit, arguments, and start and end time are stored next to the results.

*When should a faulty eval be repaired?*
Right after the baseline. Claude reads each failing task, judges whether the app or the eval is at fault, and fixes eval bugs at once, because a later change to the eval makes earlier numbers useless.

*Does that let Claude rewrite what counts as correct?*
It does not. A bug in a check is Claude's to fix, but an expected outcome belongs to the person. When Claude thinks one is wrong, it raises it at the post-baseline check-in along with what the system did instead. Otherwise the eval would drift toward the system's current behaviour, bugs included.